Film-festival programs, with a synopsis for each of 300 screenings, come out of a tool that tries Claude Sonnet 5.6 first and Claude Opus 5.6 for the gala edition. The developer is picking between AWS and Azure hosting, and both models must be able to finish a program over several calls.

The feature in play is Resumable Messages, a beta enabled with `resumption-2026-10-08` that continues a paused turn from a resumption token. Support for these two models varies:

| Platform | Claude Opus 5.6 | Claude Sonnet 5.6 |
| --- | --- | --- |
| Amazon Bedrock | No | No |
| Amazon Bedrock (bedrock-runtime) | No | No |
| Claude Platform on AWS | Yes | Yes |
| Microsoft Foundry (hosted on Azure) | No | Yes |

Of these four, Claude Platform on AWS is the one that covers both models.